**"no local has this name" in a Claude Approvals policy**

*I typed my teammate's handle with an @ in front, the way I'd mention them on GitHub, and now Claude Approvals refuses the policy file with "no local has this name". What's going on?*

Claude Approvals, the check that reports who still has to approve a GitHub pull request, couldn't find a local with that name. A local has to be defined in a policy file before it can be referenced. If you meant a local, define it in this policy file or in a policy file above it. If you meant a person or a team, as you did here, remove the prefix: a login or a team is written with no `@`. The whole policy file stays unusable while this refusal stands.